`tenant` is a claim in the workload authorization grant, the short-lived JWT that identifies an agent in Claude Managed Agents (beta, by request). Requiring it to match the customer is an extra check to consider, on top of the mandatory exact match of `iss` against a stored customer issuer. Claude Managed Agents gives each customer a unique issuer URL, whereas some other issuers serve many customers and use `tenant` to distinguish them.